"Is that number good?" a trustee asks when grant writer Joanne shows her nonprofit's donor retention chart. She has no comparison point, and her browser is filling with half-read reports.

Research mode in the Claude app can find sector benchmarks, meaning comparison figures from similar organizations, for her key metrics. In the conversation where Claude built her charts, Joanne can ask it to use Research mode and spell out the comparisons: donor retention rates for organizations in her budget range (for example, $500K-$1M annual), average gift sizes for similar mission areas, and program satisfaction scores for workforce development nonprofits. She can end the prompt with, "Then add these benchmarks as reference lines on our existing charts." The trustee then sees the organization's results drawn against the sector figures.